Keyboard access, interactive elements and modal dialogs are the three areas covered by on-request guided tests in one Deque plugin on the Claude marketplace. Alongside those tests, the plugin currently drives a three-step workflow on the Axe MCP Server: scan, then remediate, then verify. Its listing presents this as the present scope and says it is expanding over time. The plugin is called Axe Accessibility.